# How to build a Zoom Scribe transcription proxy following the Fast Mode Node Example

These steps follow the Fast Mode Node Example in the scribe skill of the Zoom plugin, a minimal backend proxy for synchronous transcription in Node.js.

**Import the three packages and create the app.** `express` serves the route, `multer` takes uploads and `jsrsasign` signs tokens.

```js
import express from 'express';
import multer from 'multer';
import { KJUR } from 'jsrsasign';

const app = express();
const upload = multer({ storage: multer.memoryStorage() });
app.use(express.json());
```

**Set two environment variables.** The example reads `ZOOM_API_KEY` and `ZOOM_API_SECRET`.

**Sign a JSON Web Token (JWT).** Call `KJUR.jws.JWS.sign` with the HS256 algorithm. Place the API key in the payload as `iss`, alongside the issued-at time `iat` and the expiry time `exp`, and pass the API secret as the signing key.

```js
const iat = Math.round(Date.now() / 1000) - 30;
const exp = iat + 60 * 60;
return KJUR.jws.JWS.sign(
  'HS256',
  JSON.stringify({ alg: 'HS256', typ: 'JWT' }),
  JSON.stringify({ iss: process.env.ZOOM_API_KEY, iat, exp }),
  process.env.ZOOM_API_SECRET,
);
```

**Call Zoom Scribe.** Send a POST to `https://api.zoom.us/v2/aiservices/scribe/transcribe` and put the JWT in the `Authorization` header after the word `Bearer`. The body is multipart `FormData` when the caller uploaded a file, and JSON sent with `Content-Type: application/json` when no file was uploaded.

**Relay the result.** Read Zoom's response with `response.text()`, then answer your caller with that text, Zoom's status code and the JSON content type.

```js
const text = await response.text();
res.status(response.status).type('application/json').send(text);
```